The `!` chain line in `prefix_diff.py` output appears as `CHAIN-BREAK` and counts toward the Python script's exit status. Read it as a real break rather than a warning. It fires when turns already sent to the Claude API return with their `thinking` blocks changed in a way the API rejects under preserved thinking (Claude Mythos 5.1, Claude Sonnet 5.5 and other supporting models), for instance a block missing from the middle or blocks reordered. Messages that were summarized but never removed trigger it as well.